**Remote marketplace mods that count as the organization's**

A mod (a plugin running code inside Claude Code) from a remote marketplace, such as a GitHub repository, can count as the organization's on Claude Code v2.1.324 or later. Managed settings must do all three of these:

- Set the mod's plugin to `true` in `enabledPlugins`.
- Declare the marketplace in `extraKnownMarketplaces`.
- List the mod's id, such as `acme-guard@acme-tools`, in `prependPlugins` or `appendPlugins`.

With `prependPlugins`, also list `sec-default@builtin` to keep the built-in guard, Claude Code's own policy mod. Pinning the marketplace and the mod's entry controls when the mod's code changes.